A Claude Code session can be live on a second self-hosted runner while the first runner is still executing its cleanup script. On v2.1.236 or later, this overlap is possible when the session was released while waiting on a prompt, a permission prompt for example, because release precedes the script in that case. Earlier versions used the release-then-run order regardless of what the session was doing. The script in question is the `post-session` lifecycle hook of self-hosted environments, a public beta on Team and Enterprise plans.